**Is a budget amount of `"25000"` twenty-five thousand dollars?**

*I copied that value into my session setup and a teammate panicked.*

Your teammate can relax: it's $250.00. A Claude Managed Agents (beta) session budget caps the spend of a session, including its dynamic workflow runs, and the amount is expressed in cents. A `max_list_cost.amount` of `"25000"` therefore means $250.00, not $25,000.

To convert, multiply your dollar figure by 100, so a $5 cap is written `"500"`. Reading the field as dollars gives you a cap one hundredth of what you intended, and runs pause as soon as the session reaches it. Runs paused that way resume when you raise or remove the budget.